After Claude Code refused `\\server\share` as a working directory, Ivan tried a trick: he created a junction inside his project that points at the share and added that local-looking folder. Claude Code refused it too.

From v2.1.257 on, Claude Code treats these as network paths and won't add them as working directories:

* UNC shares such as `\\server\share`.
* Local paths that reach a network location through a symbolic link or junction.
* Automount paths such as `/net/<host>`, unless Claude Code was launched from a directory under that host's automount. Reads under that automount still go through the network path check.

Mapped drive letters and `\\wsl$` paths don't count as network paths. Ivan drops the junction, runs `net use Z: \\server\share` in PowerShell, and passes the drive at launch with `claude --add-dir Z:\`.